To learn how many tokens a Claude API request wrote to the 5-minute prompt cache and how many to the 1-hour one, the total alone is not enough. A response reporting `cache_creation_input_tokens` of 248 might have written 100 tokens for an hour and 148 for five minutes. The breakdown, whose values always add up to that total, appears in `usage` under `cache_creation`:

```json
"cache_creation": {
  "ephemeral_5m_input_tokens": 148,
  "ephemeral_1h_input_tokens": 100
}
```